# Decision Guide: Which Zoom Meeting SDK Path to Take

**Is the goal a complete Zoom meeting inside your own app?** If the application should host whole meetings with Zoom's UI and features, on the web or on mobile, the matching document is "Embed Meetings." It is a use-case guide in the Zoom plugin for Claude, found under partner-built in Anthropic's knowledge-work-plugins GitHub repository. It builds on the Zoom Meeting SDK and names zoom-meeting-sdk as its primary skill.

**Which platform does the app run on?** For iOS, Android or Desktop, the guide gives one answer, a Native SDK. For the web there are two view options to choose between, Component View and Client View.

**On the web, will you build an interface around the meeting?** Choose Component View, which embeds the meeting in a particular DOM element and offers customizable UI elements.

**Should the meeting fill the page with the traditional Zoom UI?** Choose Client View. Its setup imports `{ ZoomMtg }` from `@zoom/meetingsdk`, loads dependencies with two calls, and initializes with a `leaveUrl`. The join call goes inside the `success` callback of `ZoomMtg.init()`.

```javascript
import { ZoomMtg } from '@zoom/meetingsdk';

ZoomMtg.preLoadWasm();
ZoomMtg.prepareWebSDK();

ZoomMtg.init({
  leaveUrl: 'https://your-app.com/meeting-ended',
  success: () => {
    ZoomMtg.join({
      sdkKey: SDK_KEY,
      signature: signature,
      meetingNumber: '123456789',
      passWord: 'password',
      userName: 'John Doe',
      userEmail: 'john@example.com',
      success: (res) => { console.log('Joined meeting', res); },
      error: (err) => { console.error('Join error', err); }
    });
  }
});
```